# Design note: what goes into the Meridian judge and what comes out

This note records four design choices behind the LLM judge in Claude Academy's Meridian example eval. Meridian is a fictional engineering consultancy. The judge is a second model that checks `top_risk`, the sentence that a Claude model extracts from each monthly project report.

**Three inputs, kept apart.** The prompt contains the report, the answer being graded, and the rubric, which is the written set of rules for correct and incorrect answers. Every one of the three sits inside its own XML tags, which makes the judge less likely to confuse them.

**No answer key in the prompt.** A person wrote an expected answer for each report, yet the judge never sees it. The judge decides from the report itself, so an answer isn't marked down merely for phrasing the risk differently from the person who wrote the key. The expected answer stays on file, because it is the record of the right answer when someone grades a sample by hand.

**Two output fields.** The response schema has `explanation` and `verdict`. The `verdict` must be one of `correct`, `incorrect`, or `unknown`. The `explanation` briefly states why the judge ruled as it did, and it is the field to read when an answer went wrong and the cause isn't obvious.

**A way out.** Of the three verdict values, `unknown` matters most. It lets the judge report that it can't tell. Remove it, and every uncertain case forces a guess between `correct` and `incorrect`.